A name-keyed set is how the Claude API treats `tools` in the preserved-thinking prefix check, the test that the conversation before a replayed thinking block has not changed. Array position is therefore not compared. These two lists of unchanged tools are equivalent for the check:

```json
[{"name": "get_order", "description": "Fetch an order", "input_schema": {"type": "object"}},
 {"name": "list_items", "description": "List items", "input_schema": {"type": "object"}}]
```

```json
[{"name": "list_items", "description": "List items", "input_schema": {"type": "object"}},
 {"name": "get_order", "description": "Fetch an order", "input_schema": {"type": "object"}}]
```

The equivalence holds only while the tools themselves stay the same.